**Q: New breakout in agent-sdk-workshop. What files do I have to create?**

A template gives you all of them, so you don't create them by hand. In Anthropic's agent-sdk-workshop repository, a breakout (an agent built around one use case for attendees to run and improve) begins as a copy of `extend/_template`:

```bash
cp -r extend/_template 02-breakouts/my-agent
```

The copy in `02-breakouts/my-agent` holds the three files that every breakout needs: `config.py`, `run.py` and `README.md`. It also includes a `data/` directory, which is empty at this point. You fill that directory later with JSON mock data for your scenario. Replace `my-agent` in the command with the name you want for your own breakout.